After several edits, an agent in Claude Managed Agents has several versions, because each update that alters it produces a new one. A Java program that needs to see every version and its update time reads `version.version()` and `version.updatedAt()` from each entry. The entries come from the beta call `client.beta().agents().versions().list(...)`, given the agent's ID and iterated through `autoPager()`.

```java
for (var version : client.beta().agents().versions().list(agent.id()).autoPager()) {
    System.out.println(version.updatedAt() + " -> " + version.version());
}
```